**A new setting in the wrong copy of the configuration**

An operator preparing self-hosted Claude Managed Agents 0.20.0 has two copies of the settings: the old release's and the new release's. Adding an upgrade setting to the old copy is risky, since that release won't start with a setting it doesn't support. Edits therefore belong in the new copy alone and happen before the maintenance window, except where an item directs otherwise. The edits themselves come from the "From" groups of release-specific changes, which are applied in order from the first group through the one that matches the release currently installed.